**Quick checklist, please: Tunnel OAuth configuration or split metadata for an MCP tunnel in Claude Enterprise?**

Tunnel OAuth configuration keeps the OAuth URLs in a connector setting. Split metadata edits two documents, the authorization server's metadata and the MCP server's `/.well-known/oauth-protected-resource`, to list one hostname for browsers and a tunnel hostname for Claude.

Choose Tunnel OAuth configuration if any of these is true:

- Clients on your own network read either document to sign in.
- You can't edit both documents.
- You prefer to keep tunnel hostnames out of them.
- Your authorization server adds its own issuer to the redirect after sign-in, which Keycloak does.

Split metadata is the choice only when every item above is false.